Amazon Bedrock and Claude Models on Google Cloud (Google managed) handle a user profile ID, the end-customer identifier on a Claude request, in three notable ways. First, a malformed ID is rejected with a `400`; on Amazon Bedrock this applies to requests that can carry a user profile ID. Second, a request can be refused if the user profile has an open restriction or ban. Third, a successful response is not confirmation that the ID matches one of your user profiles, so it can't serve as a test of the ID.